To list the Slack workspaces set up in Claude Tag from a Terraform configuration, use Anthropic's official provider, whose only official address is `source = "anthropics/anthropic"`. The provider is in public beta, so breaking changes may require configuration updates. The listing comes from the data source named `anthropic_beta_claude_tag_slack_workspaces`, which places its results in the read-only `items` list. Four optional arguments shape the request: `betas`, `include_inherited`, `max_items` and `slack_workspace_id`.

```hcl
data "anthropic_beta_claude_tag_slack_workspaces" "workspaces" {
  include_inherited = true
  max_items         = 10
}
```